**Admin API as a substitute for Console clicks in CMEK setup**

The Admin API lets you script the Claude side of setting up a customer-managed encryption key (CMEK) on Claude Platform. It covers the part that is otherwise done by hand in the Claude Console: adding the key and attaching it to a workspace. Keep in mind that an attached key can't be removed from the workspace or replaced.